Who attested to a security control, and when? Security posture results from the Compliance API on Claude Platform can answer both from one object on the control. Take the example response given to a Compliance Access Key with the scopes `read:compliance_org_data` and `read:compliance_user_data`. Both of its non-null attestations identify a user with a `type` and a `user_id`, as in `{"type": "user_actor", "user_id": "user_01AbCdEfGhJkLmNpQrStUvWx"}`. That user object is `attested_by`, which is nullable, for example after the person's account is deleted. The time is in `attested_at`, and `state` and `comment` complete the `attestation` object.